**Q: Honestly, I'd be happy to let Claude Desktop keep itself current so I don't have to repackage builds all the time. But how do I keep our MDM showing it as installed once the app has moved past the version I deployed?**

Let Claude Desktop for Windows own its versions and make detection tolerant of newer ones. There are three steps:

1. Leave the `disableAutoUpdates` policy unset, so the in-app updater keeps running.
2. Deploy the MSIX a single time, through an `Add-AppxProvisionedPackage` install wrapped as a Win32 app.
3. Give the MDM (mobile device management tool) a custom detection script built on this command:

```powershell
Get-AppxPackage -Name Claude
```

The script should pass when the reported version is greater than or equal to the one you provisioned. With that check, the MDM continues to report Installed after the app updates itself.